A market research firm runs several cooperating agents in one session on Claude Managed Agents (beta). Midway through, an analyst asks for two changes: stop every agent from opening a low-quality content site, and take file editing away from one helper agent.

The first change can be made in place. Update the tools of the session while it is `idle`, sending the whole `tools` array. New `allowed_domains` and `blocked_domains` lists on the web tools of the agent that the session runs also apply to all the other agents, starting from each agent's next turn. In Java and PHP the fields are `allowedDomains` and `blockedDomains`, and in C# and Go they are `AllowedDomains` and `BlockedDomains`.

The second change cannot be made that way. A session update leaves the other agents' enabled tools and permission policies as they were. To remove `edit` from the helper, update that agent and then start a new session.